`agent` is the optional body parameter that carries agent configuration changes in Update Session, the beta Claude Managed Agents endpoint on Amazon Bedrock (`POST /anthropic/v1/sessions/{session_id}`). Only two parts of the configuration are updatable mid-session: `tools` and `mcp_servers`. The session must not be running when this update is made. A value of null is handled the same as omitting `agent`. Its type is `BetaManagedAgentsBedrockSessionAgentUpdate`.

```json
{"agent": {"mcp_servers": []}}
```

This body updates the agent by clearing its MCP server list.